**Shortening the first-turn wait for MCP servers**

First turns in the TypeScript Claude Agent SDK could be delayed while MCP servers connected. In version 0.3.274, servers from plugins or settings files stopped causing a wait of up to 2 seconds when tool search defers their tools, although servers in `options.mcpServers` continued to be awaited. To cap the wait, or turn it off with `0`, that release offered a variable supplied through `env`: `CLAUDE_CODE_MCP_STARTUP_WAIT_MS`. Since 0.3.284, a value of `0` does not remove the wait of up to 2 seconds for a server that an `mcp_tool` hook or `allowedTools` names.